Pulling people, organizations and places out of text as JSON is possible with a Claude tool whose schema nests objects in an array. Given a passage beginning "John works at Google in New York.", a sample Python run on `claude-haiku-5-5` produced entries like this one:

```python
{'name': 'Google', 'type': 'ORGANIZATION', 'context': 'John works at Google in New York.'}
```

Each object has three required string fields, `name`, `type` and `context`, and all objects sit in a required array called `entities`. The tool defining that shape is `print_entities`, from the April 2024 Claude Cookbook recipe on JSON extraction with tool use.